A news-monitoring agent has said nothing for a long while, yet its session shows `running` and runtime keeps adding up.

In Claude Managed Agents sessions created with async tools, a refusal or an error can stop the agent and leave its scripts open. Runtime accrues while those scripts work, and a `user.interrupt` ends them. Read `session.error` events, and check `stop_details.type` on every idle, including idles with `requires_action`. In Python:

```python
if event.type == "session.error":
    print(f"Session error: {event.error.message}")
elif event.type == "session.status_idle":
    if event.stop_details and event.stop_details.type == "refusal":
        print("Stopped early: refusal")
```

Keep reading the stream after an error, since scripts can stay open. A refusal is reported only on an idle, and that idle might never arrive. A `running` session gone quiet, like this one, can need a `user.message` or a `user.interrupt`.